A chief engineer reads the words "no obvious blocking patents" in a memo about his team's new battery housing and starts drafting an email to say the design is cleared. The company's lawyer stops him.

The memo came from the fto-triage skill in Anthropic's ip-legal plugin (claude-for-legal repository). According to the skill, that result means only that the triage didn't find a blocking patent. It does not mean the product is clear.

The skill contrasts its output with a formal freedom-to-operate (FTO) opinion, which it describes as a professional legal judgment, usually by registered patent counsel. Such an opinion is based on a comprehensive search, full claim construction, and an element-by-element infringement analysis against each claim of each relevant patent. The triage is "a structured first look at what might be out there."